# Decision Guide: What to Do Next With Your Prompt

Claude Academy's "Claude with Amazon Bedrock" course teaches prompt engineering as a five-step cycle: set a goal, write an initial prompt, evaluate it, apply a technique, and re-evaluate. Find your situation below to see which step comes next.

**You have no stated goal.** Set one first. The course's example goal is a prompt that generates one-day meal plans for athletes.

**You have a goal and no prompt.** Write something simple and naive, because its job is to establish a baseline. The course's first version asks "What should this person eat?" and then lists the athlete's height, weight, goal and dietary restrictions.

**You have a prompt and no score.** Evaluate it. Prompt evaluation means testing prompts automatically, and it is what leads into engineering practices such as structuring a prompt with XML tags.

**You have a baseline score.** Choose a technique and apply it. The options the course lists are being more specific, adding output formatting requirements, using structured prompts and implementing multi-shot examples.

**You have just changed the prompt.** Re-evaluate to verify that performance improved. Every technique should lift the evaluation score, which makes progress toward the goal measurable.

**You have re-evaluated and want to refine further.** Return to applying a technique. The last two steps of the cycle are the ones that repeat.